# Questions about reusing a server name in `setMcpServers()` (TypeScript Agent SDK)

`setMcpServers()` identifies MCP (Model Context Protocol) servers by name and reports the outcome in `added`, `removed` and `errors`. What happens when a name is already in use depends on the kind of server that holds it.

**My stdio server has the same name as one in `.mcp.json`. Whose tools does the session use?**
It uses yours. A stdio, HTTP or SSE server passed in the call supplies the tools under that name, in place of the server from an MCP installation scope such as `.mcp.json`.

**Does that hold after my app reloads plugins?**
On versions before Claude Code v2.1.305, Claude Code could disconnect your server and connect the installation-scope server when the app reloaded plugins.

**Can I replace a built-in server by naming it?**
No. If the call names a built-in server that the CLI started at startup, Claude Code discards that entry and lists it in `errors`.

**I named my in-process SDK server again. Why is the old instance still running?**
An in-process SDK server that was already registered, whether through the `mcpServers` option or an earlier call, keeps both its running instance and its timeout when it is named again. Outside a cloud session, getting a new instance takes two calls: one that omits the server, followed by one that names it.

**Do its policies reset when I name it again?**
They stay as they are unless you pass a `tools` policy list for that server. Any list you pass replaces the existing policies, and that includes an empty list.